An antibody team lead has two worries about a new design campaign. His target has a close relative that the binder must leave alone, and his team already has molecules covering part of the target's surface. Binder Gauntlet, Anthropic's Claude Code skill for designing de novo miniprotein binders, has an optional input for each.

The first is a counter-target: a close homologue that the binder should not bind, supplied in the same format as the target. It is for cases where selectivity matters, and Claude refolds candidates against both proteins.

The second is a few sentences of prior knowledge in the prompt. There he can say which surface matters biologically, which epitopes (binding sites on the target) his existing molecules cover, any length or composition limits from the expression system, and the intended format: bare binder, Fc fusion or tracer.